A general counsel at a mid-sized logistics company has a stack of software subscription contracts to get through. She wants a review that concentrates on how these deals renew, how prices climb and how her company gets out.

Anthropic's GitHub repository anthropics/claude-for-legal has a skill for this in its commercial-legal plugin, also called the Commercial Counsel plugin. The skill is named saas-msa-review, and it is a reference skill for reviewing SaaS (software as a service) subscription agreements. It focuses on five areas that its description says matter most in subscription deals: auto-renewal mechanics, price escalation, data portability, uptime SLAs (service level agreements) and subprocessor rights. The plugin's README states that every output is a draft for attorney review, not a legal conclusion, so she still reviews, verifies and decides.